The Anthropic SDK for PHP is a library that gives PHP applications access to the Claude API. Code written in PHP creates an `Anthropic\Client` object with an API key and then sends messages to Claude through that client. The library is installed with Composer under the package name `anthropic-ai/sdk`. It runs on PHP 8.1.0 or later and needs a PSR-18 HTTP client in the project. Full documentation is at platform.claude.com/docs/en/api/sdks/php.